**Q: I just pointed Claude Desktop at our OpenTelemetry collector and I'm seeing several different service names. What is each one?**

Claude Desktop on third-party (3P) exports logs and metrics to your collector, and the `service.name` value tells you where each record came from:

* `cowork` covers chats and tasks.
* `claude-code-desktop` covers Code sessions, unless `otlpResourceAttributes` sets a different `service.name`.
* `claude-desktop` holds the desktop application's own events.
* `claude-code`, or a `service.name` that you set, covers signed-in terminals. This one applies if you manage Claude Code in the terminal from the Enterprise Admin Console.

If Code session records show up under a name you don't expect, check whether `otlpResourceAttributes` overrides it.